Lena, a freelance developer, has written a Claude Code plugin and bundled a few helper executables with it. She hopes people will use it through claude.ai, and she wants to catch anything that would get it turned away before she shares it.

Claude Code 2.1.336 added a check for one such problem. claude.ai refuses a plugin that has files in its `bin/` folder, and `claude plugin validate` now warns about such a plugin. With the `--strict` flag, validation now fails on it instead:

```bash
claude plugin validate --strict
```

If Lena placed her helpers in `bin/`, a plain `claude plugin validate` run shows her the warning, and the strict run fails. Either result tells her that claude.ai would refuse the plugin in its current layout.